A contractor working on a bike-rental app opens Claude Code at a café, signed in with the Claude account that belongs to his client's Claude Enterprise organization. It worked at the client's office yesterday. Today it shows a 403 API error with this text:

```
Your IP address isn't in this organization's allowed range.
```

The client has turned on the Claude Enterprise IP allowlist, a beta feature that allows covered apps to be used only from specific IP ranges. Claude Code is one of those apps when users sign in with their Claude account, and this 403 error is how it tells a user that the list has blocked them. The café's public address isn't listed. He can reconnect through a network on the list, or ask an owner or primary owner to add the address that he works from.